**Reference: Copilot Money connector tools for accounts, categories and recurring charges**

The Copilot Money connector links Claude to Copilot Money, a personal finance app. Its tools are the named operations through which data is retrieved, and each name begins with `get-`. The connector is currently read-only: it views a user's data and has no ability to change transactions, categories, or budgets. Three groups of tools are listed below.

*Accounts, income, goals and net worth (six tools)*

```
get-accounts
get-account-balance-history
get-account-performance
get-monthly-income
get-goals
get-networth-history
```

*Spending categories (five tools)*

```
get-categories
get-categories-aggregated-key-metrics
get-categories-monthly-spent
get-category-key-metrics
get-category-monthly-spent
```

Two names in the category group are easy to confuse. The plural `get-categories-monthly-spent` and the singular `get-category-monthly-spent` are separate tools. Likewise, `get-categories-aggregated-key-metrics` sits alongside `get-category-key-metrics`.

*Recurring charges (four tools)*

```
get-recurrings
get-recurring-payments
get-recurring-key-metrics
get-recurring-aggregated-key-metrics
```

The recurring group repeats a pattern seen among the category tools, pairing a key-metrics tool with an aggregated key-metrics tool. Note that `get-recurrings` is spelled with a final "s", and that `get-networth-history` writes "networth" as a single word with no hyphen inside it.